Putting AI agents beside employees in every business function, rather than using AI only to speed up software development, was the step one global technology company took as part of a strategy it named "AI-nization." The earlier, engineering-focused stage relied on Claude Code, and the later agents were built on Anthropic's Claude Managed Agents. The company is Rakuten, whose more than 70 businesses cover e-commerce, travel, fintech, digital content and communications.